Henrik is writing a small admin panel for a publishing house, and its table shows ten rows at a time. A colleague's weekly report needs the opposite: all of the organization's Claude caps in one go, with no looping.

Both needs are met by the optional `limit` query parameter of List Organization Rate Limits, the Claude API's beta organization endpoint `GET /v1/organizations/rate_limits`. The parameter sets the maximum number of items per page and accepts values from `1` to `1000`. Henrik's panel sends:

```bash
curl "https://api.anthropic.com/v1/organizations/rate_limits?limit=10" \
    -H 'anthropic-version: 2026-10-21' \
    -H "Authorization: Bearer $ANTHROPIC_API_KEY"
```

The weekly report leaves `limit` out. In that case every remaining matching entry comes back in a single page, and `next_page`, the response's cursor to further results, is `null`.